Working through the context for a demand letter can lead a lawyer to conclude that direct negotiation is the better route and that nothing should be sent. Such a session counts as a valid outcome, and the intake record it produced is still regarded as valuable. That position is set out in `demand-intake`, a skill in the litigation-legal plugin of Anthropic's claude-for-legal GitHub repository, which lists deciding whether to send the letter among the things it does not do.